Claude's cloud browser, which runs on Anthropic's servers, has a card in the chat or task. On web and desktop, a user opens the browser from that card by selecting the side panel icon, whose tooltip reads "Open browser in side panel." From there, the user can select "Take control" while a page is open. The cloud browser is in beta and is rolling out gradually on Pro, Max, and Ultra plans.